Version `2026-10-21` of the Claude API reached most platforms with no model condition attached and one platform with a condition. It was released on the Claude API itself, Claude Platform on AWS, Microsoft Foundry, Claude Models on Google Cloud (Anthropic managed), and Claude Models on Google Cloud (Google managed). Amazon Bedrock was the exception: there it became available for Claude 4.7 and later models, and earlier Claude models on Bedrock keep the API version they use today.